When holding `Space` starts no recording in Claude Code's hold-mode voice dictation, the prompt input shows which problem you have. Seeing only one or two spaces and then nothing indicates that dictation is enabled but the held key goes undetected; detection requires the terminal to send key-repeat events, which fails if the operating system has key-repeat turned off. Avoid that dependency by moving to tap mode with `/voice tap`. Seeing spaces accumulate continuously indicates that dictation is probably off, and the command to turn it on is `/voice hold`.